`sector-seeds.md`, titled "Sector Seed Companies Reference", is a reference file of the funding-digest skill in the partner-built S&P Global plugin, which lives in the GitHub repository anthropics/financial-services. Its path is `plugins/partner-built/spglobal/skills/funding-digest/references/sector-seeds.md`. The file holds lists of seed companies, meaning starter names for each sector. The skill draws on them to bootstrap the company universe when a user specifies a sector without naming any companies.